Researchers at a biotech lab draft slides with Claude, analyze data in a desktop app and script in an IDE. The developer writing the lab's archive tool wonders whether one integration reaches all of these.

One can: the Compliance API's local session endpoints. Local sessions run on users' machines while they are signed in with a Claude Enterprise account, in these products:

- Cowork in Claude Desktop
- Claude Code in the terminal, Claude Desktop or an IDE extension
- The Claude Science desktop app (beta coverage)
- Claude for Microsoft 365: Excel, PowerPoint, Word, Outlook
- The add-ins for Google Docs, Sheets and Slides (beta coverage)
- Claude in Chrome's classic side panel and scheduled shortcuts (beta coverage)

Exceptions apply. Claude Code authenticated with a Claude Console Developer API key or run through a third-party cloud platform is excluded, as are zero data retention sessions. With HIPAA readiness enabled, only Cowork and Claude Code are returned.